Most of Omar's work as a robotics graduate student happens on a lab machine that he reaches from his laptop's editor over the network. He reopens week-long coding conversations there and wants to know whether the wait for them to load has been shortened.

Claude Code 2.1.334 improved this in its VS Code extension: long conversations finish loading faster in remote windows, meaning SSH, WSL and container windows.

Two further conditions come with the improvement. It applies on Pro and Max plans, and it applies when no mods are installed. Omar connects over SSH, so the window type matches. To tell whether the speedup covers him, he checks that he is on a Pro or Max plan and that he has no mods installed.